# Incident review (illustrative): the night the plans went missing

**System.** A refactoring agent calls the Claude Messages API with `claude-sonnet-5` as the executor, the model that does the work. It consults `claude-opus-5-6` as its advisor through the beta advisor tool (`advisor_20260301`, header `advisor-tool-2026-03-01`).

**Symptom.** Overnight runs completed and the dashboard counted no failed requests, yet many runs had received no advice.

**Finding.** Those responses contained this block:

```json
{
  "type": "advisor_tool_result",
  "tool_use_id": "srvtoolu_abc123",
  "content": {
    "type": "advisor_tool_result_error",
    "error_code": "too_many_requests"
  }
}
```

**Cause.** A second team had scheduled a heavy job that called `claude-opus-5-6` directly. Advisor calls and direct calls to one model draw from the same per-model rate-limit bucket, so the job left little room for the advisor.

**Why no alert fired.** The alert watched for HTTP 429. That status appears when the executor is rate-limited, and it fails the entire request. A rate-limited advisor is reported only inside the tool result. The same holds for every advisor failure: the executor receives the error, proceeds without further advice, and the request itself does not fail.

**Actions.**

1. Inspect each `advisor_tool_result` block and record `error_code` whenever `content.type` equals `advisor_tool_result_error`.
2. Chart the codes separately, because they describe different conditions. `overloaded` means the advisor sub-inference hit capacity limits, `execution_time_exceeded` means it timed out, and `model_not_found` means the configured advisor model is not available.
3. Add advisor traffic and direct traffic together when planning load on `claude-opus-5-6`.